**Test plan: Claude Managed Agents in a workspace with Anthropic Human Review off**

**Purpose.** Confirm whether Claude Managed Agents sessions work after Anthropic Human Review, the review of safety monitoring findings by an Anthropic team, is turned off.

**Timing.** An Organization Admin configures the setting at platform.claude.com/data-controls/retention, the Data retention page. Start testing only after 2 hours, the longest that a change can take to apply.

**Predict the result first.** Sessions run with review off only when all three statements are true:

1. Access is through Claude Platform directly, not a cloud provider.
2. The workspace uses Enterprise Frontier Safeguards (EFS, which provides customer-owned storage and review) for the organization itself, not to offer EFS to its customers.
3. No user profile is attached to the workspace.

**Cases.**

| Action | All three true | Any one false |
| --- | --- | --- |
| Create a session | Allowed | Usually a 400 with `workspace_human_review_disabled` |
| Send a message to a session | Allowed | Usually the same 400 error |
| Let the session run | It runs | It doesn't run |
| Run a dream | It doesn't run | It doesn't run |

**Pass criterion.** Count a test as passed only when the session actually runs. In some workspaces that can't run sessions, the request succeeds and the failure appears later, during the run.

**Fallback.** A workspace with Anthropic Human Review on avoids these limits.

**Note for the report.** A passing result doesn't bring session data under EFS. Anthropic stores every session's data, including its prompts and responses, and EFS coverage doesn't reach it.